`option.WithHeader` in the Anthropic Go SDK v2 can set `X-Api-Key` while `option.WithAuthToken` remains the client's credential. This sends a token for a gateway along with a key for the Claude API behind it. In the C# SDK v13, keep `AuthToken` and set `X-Api-Key` with `ExtraHeaders`. The gateway must remove its `Authorization` header before forwarding, because the Claude API expects one credential for each request.

```go
client := anthropic.NewClient(
	option.WithAuthToken(gatewayToken),
	option.WithHeader("X-Api-Key", apiKey),
)
```